Moving a trivia-night question generator from signed AWS requests to API keys raises one worry: the project uses several AWS managed policies, and the developer expects to patch each role by hand. No patch is needed for roles on those policies. On Claude Platform on AWS, API key authentication depends on `CallWithBearerToken`, a route-less IAM action, and all five managed policies carry it.

Three list it by name: `AnthropicReadOnlyAccess`, `AnthropicInferenceAccess` and `AnthropicSelfHostedEnvironmentAccess`. `AnthropicLimitedAccess` gets it by including all `AnthropicInferenceAccess` actions. `AnthropicFullAccess` gets it from its `aws-external-anthropic:*` grant. The roles to check are those with custom policies scoped to a workspace ARN, since they need a separate `Allow` for `aws-external-anthropic:CallWithBearerToken` with `Resource: "*"`.